One stubborn case that stays red round after round tempts a developer to keep adding instructions to the Claude app's prompt. The fault may lie in how the case is scored and not in the prompt, so that effort can be misdirected. Scoring has been shown to matter at real scale, since a win reported as +9 points came to +3 once it was re-graded in a measured case. The step to take first is an audit of the grader.